**I assumed a desktop chat app needs barely any disk. How much free space should I really plan for with Claude Desktop on 3P?**

Plan for more than a chat app would suggest, because Claude Desktop on third-party (3P) downloads a virtual machine that it runs on the device for tasks. The recommendation is at least 20 GB free on macOS and Windows, and at least 25 GB on Linux (beta). The space has to be on the drive that holds the app's application-data directory, so free room on a different drive doesn't count. When less than about 16 GB is free, the app can refuse to download the virtual machine at all.